To debug a failing request from his laptop, Ilya, a data engineer, planned to download a key for the service account that Claude uses and try the call himself.

He shouldn't create that key. When a Claude Tag Google Cloud identity connection acts as a service account, Claude gets access by exchanging a short-lived identity token, and no service account key is stored in Claude. If the projects sit inside a VPC Service Controls perimeter, the ingress rules for acting as the service account and for calling Google APIs admit the identity from any network. The perimeter therefore doesn't stop someone holding stolen credentials, which is why keys shouldn't be created for that service account.

To confirm the rules work, Ilya can ask Claude to run the failed request again in a Slack channel where the connection applies. A perimeter change can take up to 30 minutes to take effect.